**I replaced `claude_apps` with our workspace name in the grouping string, since it looked like a placeholder. Was that right?**

No, put it back. In the Usage and Cost Analytics API, `claude_apps` is a literal part of the `group_by` value and must stay exactly as written. The only piece you substitute is the tag key between the brackets:

```python
group_by=["tags.claude_apps[cost_code]"]
```

Here `cost_code` stands in for whatever key your organization uses. Grouping a cost report by `tags.claude_apps[<your tag key>]` is what brings in chat and session tags, which label chats and Claude Code and Cowork sessions outside projects, alongside project tags. The feature is in beta for eligible Claude Enterprise organizations.